The API reference file in the team-chat skill of the Zoom plugin is titled "API Reference Pointers" and is kept short on purpose. The Zoom plugin is a partner-built Claude plugin in Anthropic's knowledge-work-plugins GitHub repository, and the file lives at `partner-built/zoom-plugin/skills/team-chat/references/api-reference.md`. It calls itself "intentionally lightweight" and tells readers to prefer Zoom's official REST reference for the authoritative schema.